**Reading Anthropic's internal agentic-coding benchmark**

Several cost figures that Anthropic gives for Claude Platform come from an internal agentic-coding benchmark. It contains 370 repository tasks, and each repository's own tests decide whether an attempt passed. The API numbers were collected with a plain API agent under an output cap of 128,000 tokens.

Costs are stated per attempt and follow the way a customer's organization is metered, at list prices. An agent loop sends a growing prompt with each request, so the accounting splits every request in two. The prior prompt is priced as a prompt-cache read, and the new tokens are priced as a 5-minute cache write. Some configurations add an advisor, a second model that the working model (the executor) consults during a task. Advisor calls use no cache and are priced from their recorded tokens.

Results also depend on effort, the setting that trades cost for intelligence on a single model, and "default" does not mean the same level everywhere:

| Model | Default effort |
| --- | --- |
| Claude Opus 5.5 | `medium` |
| Claude Sonnet 5.5 | `high` |
| Claude Fable 5.1 | `high` |
| Claude Fable 5.2 (Messages API) | `high` |

A comparison "at defaults" therefore sets Claude Opus 5.5 at `medium` against models running at `high`. Under those terms, Claude Opus 5.5 solved 86.6% of attempts for $0.84 USD each. The released Claude Fable 5.1, running alone at `high` with one attempt per task, solved 317 of the 370 tasks, a score of 85.7%.